**I'm designing the table that stores our ZDR eligibility decisions. A pass/fail column should cover it, yes?**

A pass/fail column holds only one of the three things you need. When Anthropic has approved your eligibility criteria in writing and you apply them to each end customer (a customer of your platform) for zero data retention (ZDR) on the Claude models the check covers, record:

1. the criteria,
2. the date,
3. the result.

Later, when you mark the end customers who met those criteria, set the type to `policy`. Marking requires a user profile for each end customer you mark. Customers who failed your approved criteria aren't finished yet: check them against Anthropic's eligibility list too.